Priya runs finance for a small chain of bakeries. Each month she has a spreadsheet of sales and costs, and each month the owners ask her the same thing: why did this number move, and can you show us? She already works in Claude and would like charts and explanations in one place.

The Zebra BI plugin, listed in the Claude marketplace, covers that work. It bundles the Zebra BI MCP connector with the skills that put the connector to use. Together they produce interactive IBCS-style charts and tables of business data (IBCS is the chart notation Zebra BI uses), variance explanations, and data stories. To get it, Priya opens the Zebra BI page in the marketplace and chooses "Add to Claude".